A path pattern in a Claude Tag Bundle domain entry is an RE2 regular expression that selects requests by path, and it can match anywhere in that path. The pattern `/docs` matches `/docs`, `/docs-old` and also `/private/docs/plan`. Starting the pattern with `^` makes it match from the beginning: `^/docs/` covers paths under `/docs/`, though not `/docs` itself. Domain entries are the allow and block rules that Claude Enterprise organizations manage through the Claude Tag API, which is in beta.